A freelancer has a JWT token for her Zoom app and needs her Windows program to present it, learn the outcome and sign out later. In the Zoom Meeting SDK for Windows, the `IAuthService` interface covers this work.

The Windows reference in the Zoom plugin, from Anthropic's knowledge-work-plugins repository, lists five methods. Three of them return `SDKError`: `SetEvent(IAuthServiceEvent*)` sets the auth callback, `SDKAuth(AuthContext&)` authenticates with the JWT, and `LogOut()` logs out. The other two return information. `GetAuthResult()` gives the auth status as an `AuthResult`, and `GetAccountInfo()` gives account info as an `IAccountInfo*`.

For her program, that means registering a listener through `SetEvent`, passing an `AuthContext` to `SDKAuth`, and checking the status. `AuthResult` values include `AUTHRET_SUCCESS` for successful authentication and `AUTHRET_JWTTOKENWRONG` for an invalid JWT token.